Hosting platform and config location are settled with the customer before any handler code gets written for a Claude for Office bootstrap endpoint, the service that returns per-user settings to the add-in. Platform choices include plain Express, a Cloud Function, Lambda + API Gateway, or another option. Per-user config may be read from a store or kept inline in the handler, and the inline approach is described as fine for a pilot. Claude is told to ask about both by the `/claude-for-msft-365-install:bootstrap` command.